**Q: Am I right that Zoom's token URL stays the same whether I use authorization code or client credentials, and only the authorize step has its own address?**

You have it right. The Zoom plugin's team-chat skill, in Anthropic's knowledge-work-plugins repository, lists the two OAuth URLs and notes that the split is easy to mix up:

```
authorize step:                https://zoom.us/oauth/authorize
token step (all grant types):  https://zoom.us/oauth/token
```

A grant type is the method used to obtain a token. User OAuth with the authorization code grant, used for the Team Chat API, and client credentials, used for the Chatbot API, both send their token step to `https://zoom.us/oauth/token`. The address `https://zoom.us/oauth/authorize` is for the authorize step.